Work that follows a standard format, such as a credit memo with its firm template, required disclosures and formatting, or the KYC onboarding checks a compliance team runs on each new client, can be captured once and reused by Claude. Anthropic says this is especially valuable where consistency matters, in heavily regulated industries like insurance and financial services. The captured workflow, made of instructions, templates and optional scripts, is called a skill.